An accounting team leader at Alter Domus has a repetitive check that is particular to her group, and she wants a helper shaped to that process. DomusAI, the company's internal AI assistant built with Claude, lets teams build specialist assistants for their own processes and share them. At the time of Anthropic's case study, Alter Domus teams had built 1,575 of these assistants. The study gives one example of what they can save. One of the company's accounting teams built a review agent to run a "Look-up" process across 4,000 GAAP statements. That agent saved approximately 5,000 hours, which the study equates to 625 working days.